An organization may want Claude to write to its warehouse from the data team's private channel while only reading from it in a general channel. This is possible because separate API keys can reach one service, each carrying its own permission level. Admins arrange this through connectors, the term that Anthropic's Claude Tag uses for the tools and API keys Claude relies on in shared channels.